Two `project_ids[]` messages on the Claude Compliance API's `GET /v1/compliance/apps/sessions/remote`, the list of cloud-run sessions, concern the ID values themselves. `project_ids[] holds a value that is not a valid project id.` means that a value is not a valid project ID. `project_ids[] does not take this kind of project yet.` means that a value is the ID of a classic project. Both are 400 `invalid_request_error` responses. Only projects in the new projects experience can be named in this filter.